**Original id or sanitized id?**

A case can end up with two spellings of its id during an eval hill-climb of a Claude app: the original, and a version the runner cleaned up for file paths. Such a runner keys its result rows on the cleaned version. The spelling to record for the split is whichever appears under `prompt_id` in `baseline/results.jsonl`, character for character. The assignment is made a single time, kept for all rounds, and stored in `_state.json`.